An unverified domain is one reason the linking step of a Compliance API sandbox can stall in claude.ai, and it is resolved by following **Verify your domain(s)** in single sign-on setup. Having no parent organization produces the same result. Even with both in place, a hybrid deployment or a parent enrolled in Centralized Management hides the control. In each case, the item absent from the Organization and access page is the **Merge organizations** section.